**Checking a handful of members, including those with nothing visible**

Say you want a row for each of six current members from `GET /v1/compliance/organizations/{org_uuid}/user_preferences`, the beta Claude Compliance API endpoint for Claude Enterprise organizations. The default response skips anyone with no saved instructions or with instructions the endpoint withholds. Two parameters solve this together. One names the members, with a ceiling of 10 IDs, and the other includes every current member with `null` for unset or withheld values. They are `user_ids[]` and `include_unset=true`, and altering either between pages produces 400 Bad Request.